Anthropic.Foundry is the package that serves as the Foundry provider in the Anthropic C# SDK. It shares the anthropics/anthropic-sdk-csharp workspace with the core Anthropic package, the Anthropic.Mcp helpers and four other providers: Anthropic.Bedrock, Anthropic.Vertex, Anthropic.Aws and Anthropic.GoogleCloud. Its release notes and version history are kept in the Anthropic.Foundry changelog, not in the changelog at the root of the repository.